**Exploring a side question without disturbing the main thread**

A research agent using Claude API message threads (beta) may want to chase a tangent and leave its main conversation as it is. The SDK helper can produce a second thread with the same history, fields and request options, at no request until that thread is used. Its first turn uploads the whole conversation as a create request, and the two run independently afterward. The method is `thread.fork()`, written `thread.Fork()` in C# and Go, `$thread->fork()` in PHP and `thread.fork` in Ruby.